# Decision guide: thinking off or adaptive thinking for a Claude API app that uses tools

A Claude API request can turn off thinking, the reasoning a model does before it responds, or it can use adaptive thinking (`thinking: {"type": "adaptive"}`). For an application that gives Claude tools, three questions help with the choice.

**Can the model turn thinking off at all?** The supported Opus models are `claude-opus-5`, `claude-opus-4-8`, `claude-opus-4-7`, `claude-opus-4-6` and `claude-opus-4-5-20251101`. The Sonnet models are `claude-sonnet-5-5`, `claude-sonnet-5` and `claude-sonnet-4-6`, and the Haiku models are `claude-haiku-5-5` and `claude-haiku-4-5-20251001`. A model that always thinks answers `"disabled"` with this 400 error:

```text
"thinking.type.disabled" is not supported for this model. Use "thinking.type.adaptive" and to minimize thinking, set "output_config.effort" to "low".
```

Sending `"between_tools"`, the type that Claude Sonnet 5.5 uses for thinking off, to such a model yields the same wording with that name substituted. Either drop `thinking` and reduce effort, or move to one of the supported models.

**Does the request ask for JSON output alongside your own tools?** Choose adaptive thinking. Claude Haiku 5.5 with thinking off can skip a tool call that it needs in this situation. An inventory lookup app that returns JSON, for instance, could get an answer for which the lookup tool was never called.

**Is Claude Opus 5 leaking internal markup?** With thinking off, Claude Opus 5 can put a tool call in its text or show `<thinking>` and other internal tags. Adaptive thinking at a lower effort level is the recommended alternative.